Two agents share one loop library at a solar installation company: a quote builder on a Sonnet model and a wiring-design reviewer on an Opus model. A pull request adds "ask for a second opinion before you commit" to both after their first turn.

That request should be narrowed. Both agents use the advisor tool (beta on the Messages API, header `advisor-tool-2026-03-01`), which lets an executor model consult an advisor model, and the added message is the mid-conversation nudge. Anthropic's tests found that its effect depends on the executor. Pass rates rose roughly 7 percentage points on Claude Haiku 4.5, showed no measurable change on Sonnet executors, and fell slightly on Opus executors.

So the wiring reviewer never gets the nudge. The quote builder gets it only after measuring when it first calls the advisor: if it already calls reliably, typically from turn N, schedule the reminder for a turn later than N.